**Compliance API session endpoints: status for Cowork and Claude Code**

The Compliance API session endpoints, which are used to retrieve session transcripts, are out of beta for Cowork and Claude Code sessions as of August 26, 2026. The change names those two products only. Transcripts of Claude Science sessions and Claude for Microsoft 365 sessions were added to the local session endpoints on the same date, and those two additions arrived in beta.